When Common Room holds little data on a user's company, or what it holds looks out of date, firmographics (descriptive company data) may not show how the company currently positions itself. Customer case studies, product pages and marketing materials can supply that fresh positioning context, which firmographics alone miss according to the Common Room plugin. For those cases, the plugin's my-company-context.md reference, in Anthropic's knowledge-work-plugins GitHub repository, instructs Claude to search the web for such materials.